Nine tools make up one Claude marketplace connector for finding contact and company data. Three have "person" in their names: `check_person_status`, `person_lookup` and `person_search`. Three include "company": `company_lookup`, `company_search` and `profile_company_lookup`. The remaining three are `account`, `ping` and `email_verify`. This tool set belongs to the RocketReach connector for Claude.